**Q: An Owner sent me a connect token for the host I'm adding to our Claude Enterprise MCP tunnel. Where does it live, and how do I know it saved properly?**

It belongs in `data/connect-token`, with mode `0400` and owner and group `65532`. The token should be named for this host and come from an Owner or Primary Owner. From the Docker Compose deployment directory, run:

```bash
(
  sudo -v && printf 'Connect token: ' && read -rs TOKEN; echo
  [ -n "$TOKEN" ] && printf %s "$TOKEN" |
    sudo install -m 0400 -o 65532 -g 65532 /dev/stdin data/connect-token &&
    sudo ls -l data/connect-token
)
```

Paste the token at the prompt. The final `ls -l` listing is your check: it should show the current time and a size above zero.